Claude Sonnet models balance strong performance with efficiency, according to Anthropic's financial services guide to building autonomous AI agents. The guide says that this balance makes them ideal for complex tasks, and it offers financial analysis and risk assessment as examples. Its description covers Sonnet models as a group with no version named, and it sits beside descriptions of Claude Haiku and Claude Opus models.